**Listing plugin marketplaces without a beta header**

A Claude Enterprise request for plugin marketplaces can go out with no beta header at all, as long as it states an API version. Anthropic's curl example for `GET /v1/organizations/plugin_marketplaces` takes this route and includes the line below next to its `Authorization` header:

```bash
-H 'anthropic-version: 2026-10-21'
```

The `anthropic-version` header becomes mandatory whenever the optional one is absent. That optional header, which the Plugins API's List Plugin Marketplaces endpoint still accepts, is `anthropic-beta: ce-plugins-2026-09-01`.